**Q: I assume listing review cases in the Claude platform's beta Compliance API only gives me the ones still open. Is that right?**

No. The List Review Cases endpoint returns open and closed cases together unless `status` is set on the request.

```
GET /v1/compliance/review/cases
```

The status filter accepts `"open"` or `"closed"`, so set it to `"open"` if you want only the cases that Anthropic is waiting for a response to. The list also spans every organization that the API key can reach, so a key that reaches several organizations gets the cases of all of them. By default, the newest cases come first.